# Design note: controlling Bash commands from a shared Claude Code file

**Goal.** Our repository's committed `.claude/settings.json` should shape how Claude Code runs shell commands for everyone on the team.

**Chosen configuration.**

```json
{
  "hooks": {
    "PreToolUse": [
      {
        "matcher": "Bash",
        "hooks": [
          {
            "type": "command",
            "command": "\"${CLAUDE_PROJECT_DIR}\"/.claude/hooks/block-rm.sh"
          }
        ]
      }
    ]
  },
  "sandbox": {
    "enabled": true,
    "filesystem": { "allowWrite": ["/tmp/build"] },
    "network": { "allowedDomains": ["registry.npmjs.org", "*.example.com"] }
  }
}
```

**The hook.** A `PreToolUse` hook with the matcher `Bash` fires ahead of each Bash tool call. Ours runs `block-rm.sh`, a script kept in the repository under `.claude/hooks/`, and that script is able to block the call.

**The sandbox.** Setting `enabled` to `true` sandboxes commands. The `allowWrite` list makes our build directory, `/tmp/build`, writable. The `allowedDomains` list pre-allows the npm registry and the example.com domains.

**If we add permission rules later.** Timing differs by rule type in a committed file. Deny and ask rules are active in every session, whether or not the folder is trusted. Allow rules, like `extraKnownMarketplaces` entries, become active only after each person trusts the repository folder itself. Trust granted to a parent folder alone doesn't activate them.

**Reach.** This file isn't limited to laptops. Cloud sessions outside a project's threads read it too, because a cloud session with one repository begins inside the clone. Reviewers should consider both local and cloud use when approving changes.